**The budget for timed runs ran out before I reached model and effort settings on our Claude API agent. My habit is to write up only what I measured. Any harm in that?**

There is. Leaving out what you didn't try is a failure mode when reporting Claude API latency work, and a sound report states which options remain untested. With no mention of model or effort, a reader can't tell whether you ruled them out or never ran them.

One sentence covers it: "Model and effort were not tested; the budget ended first." It fits in the part of the report on what's left and the next step. Limit such notes to untested options that bear on the decision.